Some model gateways accept only tokens that expire quickly, so one long-lived key in an environment variable doesn't fit them. A self-hosted Claude Managed Agents server can obtain such tokens itself. You write an HTTP callback that hands back a signed statement, called an assertion and typically a JSON Web Token. The server trades it at your OAuth token endpoint for an access token, which is the credential that the gateway receives. To turn on this callback-then-exchange flow, set `inference.credentials.supplier` to `oauth_exchange` in the server's settings file.